An expired Files API file can no longer be used in the Claude Messages API. A file gets an expiry when it is uploaded with `expires_in_seconds`, and the time appears in its `expires_at` field. After that time has passed, a message that references the file through `file_id` fails. The expiry chosen at upload should therefore cover the whole period in which requests will use the file.